**Several grants from one channel, and none shared between channels**

Seeing two or more grants from the same Slack channel while a previously issued access token is still valid is possible, so an authorization server shouldn't assume exactly one per lifetime. What Claude won't do is carry one channel's token over to another channel's requests. That separation comes from how Claude Tag stores tokens from an authorization server connection, the setup where Claude trades an identity token for your access token: the cache is scoped to each channel.